**`verification_evidence_submitted` activity (Compliance API)**

`verification_evidence_submitted` is an activity type in the Claude Compliance API feed at `GET /v1/compliance/activities`. It records that verification evidence was submitted for an organization's verification. The activity includes `actor`, the string `verification_id` (the tagged ID of the verification that the evidence was submitted for) and the string `verification_type` (the type of that verification). The fields `id`, `created_at`, `organization_id` and `organization_uuid` are optional, and the last two can be null.